A municipal librarian wants residents to ask questions about local planning history. The material is spread over many reports, some of them enormous. A volunteer developer proposes splitting everything into small pieces and sending Claude only the matching ones, and the librarian asks what that buys them.

The proposal is the chunking approach of Retrieval Augmented Generation (RAG), where documents are broken into chunks and only the chunks relevant to a question enter the prompt. It has four benefits:

- Claude can focus on only the most relevant content.
- The approach scales up to very large documents.
- It works with multiple documents, which suits a shelf of separate reports.
- The smaller prompts cost less and run faster.

In exchange, the volunteer must build a preprocessing step to split the documents and a search mechanism that finds the relevant chunks.